**Slack defaults, workspace and channel: the three Claude Tag levels**

Slack defaults are the organization-wide Claude Tag values set in claude.ai. They form one of three levels that can supply a setting to a Slack channel, alongside the channel's workspace and the channel itself. The Claude Tag API, a beta for Claude Enterprise organizations only, merges the three levels and names the origin of each value. An organization uses that combined view to check that Claude follows its policy.